`build-zoom-contact-center-app`, invoked as `/build-zoom-contact-center-app`, is a reference skill for Zoom Contact Center. It belongs to the partner-built Zoom plugin in the anthropics/knowledge-work-plugins GitHub repository, and its file is `partner-built/zoom-plugin/skills/contact-center/SKILL.md`. The skill's description says to use it after routing to a contact-center workflow. It applies when implementing app, web or native integrations, handling engagement context and state, working on campaigns or callbacks, or troubleshooting version drift.